Failure behavior and failure content are different things when hill-climbing a Claude-powered app, meaning running a fixed eval, changing the app and running the eval again. The behavior is what the app does wrong across cases. The content is the particular nouns and phrases that appear in the failing cases. A proposed change should describe the behavior. Copying content from train cases, the ones read while iterating, into the prompt is the quickest way to overfit: the train split improves and the held-out cases gain nothing.